**How big a thinking token budget should I give Claude Sonnet 5? My notes from an older project say to pick a number by hand.**

Those notes describe extended thinking, the manual mode in which a developer sets `budget_tokens`. That mode belongs to earlier Claude models.

For Claude Sonnet 5, the listed thinking mode is adaptive thinking. The model works out how much to think, and you steer it with the `effort` parameter instead of choosing a token count. So the decision to make for Claude Sonnet 5 is which effort level suits the workload. Adaptive thinking is on by default for this model, and effort starts at `high` on the Claude API if you don't set it.